**Client authentication and Permissions tabs: what a finished setup shows**

The **Client authentication** and **Permissions** tabs of a Linked billing app (Claude Platform, beta) confirm whether setup in the Claude Console is complete.

* **Client authentication:** your identity provider, its **Expected audience**, the operator service account, and the default workspace.
* **Permissions:** `billing:attribution` turned on under **Billing**, and **Offline access** turned on if you chose refresh tokens.

The app's page should also display no warning that the app can't authenticate.